**Messaging other Claude Code sessions without feature flags**

Two Claude Code sessions on one machine can message each other even when Claude Code isn't fetching feature flags from Anthropic. Reaching a session elsewhere is different: with fetching off, messages to sessions beyond the local machine can't be sent if Remote Control is unavailable. Setting either `CLAUDE_CODE_DISABLE_FEATURE_FLAGS` or `CLAUDE_CODE_DISABLE_NONESSENTIAL_TRAFFIC` rules out Remote Control, so those are the variables to check when only local messaging works.